Someone who can update an agent in self-hosted Claude Managed Agents can normally both pause it and resume it. If that person isn't an administrator and finds that the agent can't be resumed, the origin of the pause explains why: resuming is reserved for administrators when the pause came from an administrator or from risk detection, the feature that reviews sessions for risky acts. The option under which risk detection pauses agents is automatic pause, which administrators alone can enable.